If an MCP server's tools change while a Claude Opus 5.6 conversation is underway, a later request through the MCP connector can be rejected. Claude Opus 5.6 runs a prefix check on returned thinking blocks, and the tools that precede a block are part of what must stay the same. The remedy is to pin the MCP tool list. Pinned lists are a beta feature, and connector users who go without one remain exposed to server-side tool changes.